**Why a cleanup script cannot remove some plugins**

A script that prunes old Claude Enterprise plugins through the Plugins API will meet some that it cannot delete. These plugins mirror a Git repository connected by their marketplace's owner, and a deletion would be reversed as soon as the repository synchronized again. Uploads into such a marketplace are ruled out for the same reason. The way to change these plugins is to change the repository. The marketplace's source identifies them: `github`, `gitlab` or `public_git`, as opposed to `manual`, which holds uploaded plugins.